The checklist of the k12-check-for-understanding skill in Anthropic's k12-teacher-skills repository has a rule for figures and for consistency between the two files it produces, the student check and the teacher guide. Every figure must carry `<title>` and `<desc>` elements along with `role="img"` and `aria-labelledby`, in both files. The item text and the order of answer choices must also be identical between the two files.